**I'm an analyst on a sell-side M&A team. Which of the Cowork finance plugins handles things like CIMs and buyer lists?**

That's the investment banking plugin, one of the add-ons in Anthropic's open-source financial services set for Cowork. On the document side it drafts CIMs (confidential information memorandums), teasers, and process letters. It also builds buyer lists, runs merger models, and creates strip profiles. Since it's an add-on that builds on the core financial analysis plugin, install that core first so the shared tools and data connectors are available, then install investment banking. A qualified professional should review AI-generated financial analysis, including merger models, before anyone relies on it for a decision.